Status 400 from `POST /v1/organizations/rbac_groups/{rbac_group_id}/members`, the Admin API request that adds a person to a Claude Enterprise group, is returned in two cases. One is a duplicate: the `user_id` is already in the group. The other concerns the group itself: its `source_type` is `scim`, so the identity provider manages membership and the API will not change it. A user outside all of the enterprise's organizations gets 404 rather than 400.